**Q: Newbie question: can the Claude SDK's tool runner pick up a message thread I started myself, or does it insist on making its own?**

It can use yours. The SDK helper for message threads (a beta that keeps the conversation on the server, header `message-threads-2026-08-12`) has a method that gives you the SDK's beta tool runner on that same thread:

```python
runner = thread.tool_runner()
```

TypeScript and Java call it `thread.toolRunner()`, PHP `$thread->toolRunner()`, and Ruby `thread.tool_runner`. C# and Go take the tools as an argument: `thread.ToolRunner(tools)` and `thread.NewToolRunner(tools)`. Remember that once a thread has a response, the helper refuses a turn that changes `tools` or `system`.